**RBAC Role endpoints (Claude Platform Organization API)**

List RBAC Roles, Get RBAC Role and List RBAC Role Permissions are three `GET` endpoints in the Claude Platform Organization API for RBAC Roles, the roles that grant permissions in an organization:

```
GET /v1/organizations/rbac_roles
GET /v1/organizations/rbac_roles/{rbac_role_id}
GET /v1/organizations/rbac_roles/{rbac_role_id}/permissions
```

The first lists the RBAC Roles in the organization, the second retrieves one role by its ID, and the third lists the permissions that the role grants.